Priya has inherited a half-finished tool that is supposed to pull live audio out of her company's Zoom calls, and she cannot tell which step happens when. The RTMS lifecycle-flow document in the Zoom plugin lays out the order. The plugin is a partner-built Claude plugin in the `anthropics/knowledge-work-plugins` GitHub repository, and RTMS is the Zoom flow that streams media from a meeting, webinar or Video SDK session to your server.

The document covers the full path from start to streaming. Zoom sends a webhook when RTMS starts. Your server performs a handshake on the signaling WebSocket, then a second handshake on the media WebSocket. It sends a Client Ready message, begins receiving media data, answers heartbeats while the stream runs, and closes its sockets and cleans up when the stream stops. Priya can check her code against each stage in that order.